**Is there a way to make a Claude Platform workspace that even one of our org admins is kept out of?**

Not while that person remains an organization admin. Organization admins can't be removed from workspaces for as long as they hold that organization role, and they automatically have Workspace Admin access to all workspaces.

Organization billing members follow the same rule. They inherit Workspace Billing access, which lets them view workspace billing information, in every workspace, and they can't be removed while they hold the billing role. By contrast, organization users and developers have to be added to each workspace explicitly.